Bottom-and-right padding is how Claude pads an image sent through the Claude API: nothing is added above or to the left of the content. The origin `(0, 0)` therefore stays at the image's top-left corner, with x growing rightward and y growing downward. Mapping a returned coordinate to the original image needs only a linear scale on each axis. Use the resized image's width and height in that scale, since the padded dimensions are the wrong divisors.